**Design note: supporting both Google Cloud offerings of Claude in one codebase**

A shared library that must work with Claude Models on Google Cloud (Anthropic managed) and Claude Models on Google Cloud (Google managed) needs a few settings that vary by offering.

**SDK client.** Both offerings use the Anthropic SDK, through different clients.

| Language | Anthropic managed | Google managed |
| --- | --- | --- |
| C# | `AnthropicGoogleCloudClient` | `AnthropicVertexClient` |
| Go | `googlecloud.NewClient()` | `vertex.WithGoogleAuth()` |
| Java | `GoogleCloudBackend` | `VertexBackend` |
| PHP | `Anthropic\GoogleCloud\Client` | `Anthropic\Vertex\Client` |
| Ruby | `Anthropic::GoogleCloudClient` | `Anthropic::VertexClient` |

The base names are `AnthropicGoogleCloud` and `AnthropicVertex`. Every Anthropic managed client name includes `GoogleCloud`, and every Google managed one includes `Vertex`, both in lowercase for Go.

**Location.** Anthropic managed deployments use `global`. Google managed deployments need a setting that can hold a global, a multi-region, or a regional endpoint.

**Model ID.** Claude 4.6 and later models can share one value, since both offerings use their Claude API IDs. Earlier models need two values. For Claude Haiku 4.5, store `claude-haiku-4-5-20251001` for Anthropic managed and `claude-haiku-4-5@20251001` for Google managed, where `@` replaces the hyphen ahead of the snapshot date.

**Streaming.** Code that builds raw HTTP requests has to branch. Anthropic managed streaming is a body flag, `"stream": true`. Google managed streaming has its own endpoint, `:streamRawPredict`.

**Feature gates.** Before the library exposes a Claude feature on both offerings, read the **Availability** section on that feature's documentation page. It lists by name each offering where the feature is supported.